# Worked example: company facts as a dictionary with the Python Claude Agent SDK

**Task.** A script needs a company's name, founding year and headquarters as data. It uses structured outputs, the Claude Agent SDK feature that returns JSON validated against a schema the developer supplies.

```python
import asyncio
from claude_agent_sdk import query, ClaudeAgentOptions, ResultMessage

schema = {
    "type": "object",
    "properties": {
        "company_name": {"type": "string"},
        "founded_year": {"type": "number"},
        "headquarters": {"type": "string"},
    },
    "required": ["company_name"],
}


async def main():
    try:
        async for message in query(
            prompt="Research Anthropic and provide key company information",
            options=ClaudeAgentOptions(
                output_format={"type": "json_schema", "schema": schema}
            ),
        ):
            if (
                isinstance(message, ResultMessage)
                and not message.is_error
                and message.structured_output
            ):
                print(message.structured_output)
    except Exception as error:
        print(f"Session ended with an error: {error}")


asyncio.run(main())
```

**The schema.** An ordinary dictionary serves as the JSON Schema here. It declares an object with two string properties and one number property, and its `required` list names only `company_name`.

**The request.** The dictionary goes under the `"schema"` key of `output_format`, next to `"type": "json_schema"`. That value is an argument of `ClaudeAgentOptions`, which `query()` receives as `options`. The script consumes the messages with `async for`.

**The guard.** Three tests come before the data is printed. The message must be a `ResultMessage`, its `is_error` flag must be false, and `structured_output` must hold a value.

**The exception handler.** When a single-shot `query()` yields an error result, such as `error_max_structured_output_retries`, it raises afterwards. The `try`/`except` around the whole loop catches that exception and reports it.

A successful run prints a value like `{'company_name': 'Anthropic', 'founded_year': 2021, 'headquarters': 'San Francisco, CA'}`.